**Do I have to switch thinking on for Claude Opus 5, and can I switch it off at any effort level?**

No on both counts. Thinking is already on by default for Claude Opus 5, so there is nothing to enable. Turning it off with `thinking: {"type": "disabled"}` is allowed only when effort, the parameter that controls how much the model thinks, is `high` or below. Pair that setting with `xhigh` or `max` and the Claude API rejects the request with a 400 error. If you need either of those two levels, leave thinking enabled. Be aware too that with thinking disabled, tool calls written as text or internal XML tags can occasionally show up in visible output.